For a seminar on where creative agencies expect to take AI next, a business school lecturer needs one company's stated plans, separated from what it was already doing. Anthropic's case study on TRY, Norway's largest communications group and a Claude Enterprise customer, gives both. Looking ahead, TRY envisioned deeper integration of Claude with other tools and platforms, custom AI agents for specialized workflows, and exploration of multimodal applications, meaning ones that involve text, image and potentially audio. Those were ambitions. Already under way, according to the case study, TRY was creating new AI-powered service offerings for clients, developing educational resources to help clients navigate AI implementation themselves, and continuing to expand AI literacy programs across all teams.